**URL matching and automatic refresh for MCP authentication**

How does Claude Managed Agents know that a stored token belongs to the Linear MCP server and not to the GitHub one? It matches MCP credentials to servers by URL. Renewal is handled too, because MCP credentials refresh automatically. Both behaviors apply to MCP credentials kept in a vault, the platform's credential store. Reuse a vault that already exists, or call `vaults.create()` for a new one.